**Restart setting ignored when the keys are split**

A device in a third-party (3P) Claude Desktop deployment can ignore the setting that turns on the automatic restart when the two restart keys come from different places. It happens when an MDM profile that holds only app-behavior keys sets the wait, `installedUpdateEnforcementHours`, while a bootstrap server, a configuration file or any other source supplies the on switch. Put the on switch, `installedUpdateEnforcementEnabled`, into that same profile. As a general rule, both keys belong wherever `disableAutoUpdates`, the key that stops automatic updates, is set.